# Worked Example: Laying Out State for a Zoom Approval Bot

Suppose a developer is designing a Zoom Team Chat bot that takes a request through several steps, waits for an approval, and must know which user in the company's internal system corresponds to each Zoom user. The developer consults the team-chat skill of the Zoom plugin, a partner-built Claude plugin in the `anthropics/knowledge-work-plugins` repository on GitHub. The relevant file is:

```
partner-built/zoom-plugin/skills/team-chat/examples/database-integration.md
```

**Step 1: check whether state is needed.** The file advises storing state, meaning information the bot keeps between interactions, when a bot needs multi-step workflows, approvals, or linking of Zoom users to internal system users. This bot has all three needs, so the advice applies to it.

**Step 2: start from the suggested tables.** The file lists three, each with its columns in parentheses:

```
installations (account_id, bot_jid, created_at)
users (zoom_jid, internal_user_id)
workflows (workflow_id, status, payload_json)
```

**Step 3: match the tables to the design.** For the link between accounts, the developer uses `users`, the only two-column table, where `zoom_jid` sits next to `internal_user_id`. The multi-step request fits `workflows`, whose three columns are `workflow_id`, `status` and `payload_json`. The third table, `installations`, holds `account_id`, `bot_jid` and `created_at`.

**Step 4: decide what remains open.** The Zoom plugin's example presents these tables under the heading "Suggested Tables" and gives table and column names only. Column types, the values that `status` can take and the choice of database are not specified there, so the developer settles them for this bot.